Backgrounding a Claude Code session can take a running MCP task (a long job that a Model Context Protocol server runs itself) along with it. The task moves to the background session when it was started in the current main conversation, you haven't made Claude wait for its result, and its server is remote with neither `headers` nor `headersHelper` configured. This move requires Claude Code v2.1.330 or later. If the task did move, attach to the background session and ask Claude for the result there.